**Modernizing a large codebase with little supervision**

An insurance software team has a sprawling old codebase to restructure. Engineers currently feed files to a chatbot one at a time, and they want an assistant that works through the repository on its own for several hours.

Claude Opus 5.6 is the Claude model to start with. It is built for long-running agentic coding and knowledge work, and most workloads start with it. Its model ID is:

```
claude-opus-5-6
```

It is the suggested starting point for complex agentic coding and enterprise work, including multihour autonomous coding agents, large-scale refactoring, complex systems engineering, vision-heavy workflows, and computer use.

The restructuring project is large-scale refactoring done by a multihour autonomous agent, so it matches two of those use cases. The team implements with Claude Opus 5.6, optimizes its prompts for that model, and evaluates the refactored code against its requirements.